**What makes a good `deny_reason`?**

*First time writing one. Our AI security server for Inference hooks (Claude Enterprise only, I know) blocks certain prompts, and I'm unsure who I'm writing for or what to say.*

Write it for the person whose request was just blocked, since they are the one who reads it. Tell them what to change, for example which kind of content to remove. Compare two versions:

- Unhelpful: `RULE-4417`
- Helpful: "This request includes a password. Remove it and try again."

The first is a scanner code that only your security team can interpret, so it leaves the user with nothing to act on. The second names the content and the fix. Keep the text short as well, because `deny_reason` is truncated at 500 characters.